**Q: What does Claude run first in the Claude for Manufacturing onboarding workflow, before any questions?**

It finds the plant setup. The onboarding skill has Claude run this command from the task's own folder, and never `cd` into the plugin:

```
python3 -I <this skill's folder>/../../shared/scripts/plant_setup.py find
```

Here `<this skill's folder>` stands for the onboarding skill's folder. Claude then does the `setup_page_first` step that comes from the script, and reads any existing profile at `profile_path` and any existing rates at `rates_path`. Those two matter when a plant is changing its setup, because a reconfigure starts from them.